`expires_at` appears on a paused response in programmatic tool calling, the Claude API feature where Claude's code invokes tools from a code execution container and waits for the application's results. The time it holds comes later than the moment the pending call times out, so it says nothing useful about how long you have to reply. The wait for a result ends after about 4 minutes. The feature requires code execution tool version `code_execution_20260120` or later and a supported model such as Claude Opus 5.6.